**Q: I have both an admin key and an OAuth login set up. Which one does the cookbook's Admin API notebook end up using?**

The key wins. The Claude Cookbook's Admin API notebook (published August 26, 2026) uses an Admin API key if `ANTHROPIC_ADMIN_API_KEY=sk-ant-admin01-...` is set in a `.env` file next to the notebook, and falls back to the OAuth profile otherwise. In Python:

```python
import os
import anthropic
from dotenv import load_dotenv

load_dotenv()
ADMIN_KEY = os.getenv("ANTHROPIC_ADMIN_API_KEY")
PROFILE = os.getenv("ANTHROPIC_PROFILE", "admin")

if ADMIN_KEY:
    client = anthropic.Anthropic(api_key=ADMIN_KEY)
else:
    client = anthropic.Anthropic(profile=PROFILE)
```

The profile is the name you gave `ant auth login --profile`, defaulting to `admin`. An Admin API key doesn't cover service accounts or workload identity federation, so leave the variable unset when you need the `org:admin` OAuth token for those.